Claude Managed Agents (beta), including its event deltas feature for live previews of response text, is not eligible for zero data retention (ZDR). One exception exists: self-hosted Managed Agents under Legacy ZDR. Sessions in Managed Agents are stateful resources, and a session's transcript persists until you delete it.